Paidsync is the name of the connector included in TikTok Ads Skills by PaidSync.ai, a plugin listed in the Claude marketplace. It connects to mcp.paidsync.ai. The connector appears in the plugin's contents alongside six TikTok Ads skills, and it is what lets those skills work live instead of from TikTok Ads Manager exports.